Hermoso is a plugin listed in the Claude plugin marketplace. Its listing describes it as a way to handle advertising and marketing work from Claude, and says that it bundles seven Hermoso connections in one plugin. Among the connections it names are Ad Research, Ads Reporting, Ads Manager, Social Scheduler and Creator Campaigns. A single plugin carries all seven connections together.